**Q: Web search billing: per result or per query? And do failures cost anything?**

Per search. With the web search tool on the Claude API, every search Claude performs is one billed use, and the number of results has no effect on that count. A search that brings back two results and a search that brings back ten are each a single use at the rate of $10 USD per 1,000 searches. When a web search fails with an error, it is not billed. Keep in mind that the results of successful searches also count as input tokens, so the amount of returned content still matters for the token part of your bill, even though it leaves the search count unchanged.